After a backend change to `bedrock`, a travel-itinerary agent stopped looking up anything online. Nothing failed, and when the developer inspected the agent's definition, `web_search` was still listed.

This is the expected behavior in self-hosted Claude Managed Agents. When the inference provider (the service answering the server's model calls) or the gateway format doesn't support `web_search` or `web_fetch`, agents run without that tool. No error appears, and the definition keeps listing the tool, so its presence there proves nothing about whether the agent can use it. `bedrock` supports neither web tool, `vertex` lacks `web_fetch`, and `gateway` has them only in the `anthropic-messages` format.

To give the travel agent web access while staying on `bedrock`, the developer supplies it through a custom tool or an MCP server. Both custom tools and MCP tools are available with every inference provider.